**Q: I've been using `setMaxThinkingTokens()` in the TypeScript Agent SDK for ages. Is that still recommended, and what else can I reconfigure on a live query?**

`setMaxThinkingTokens()` is deprecated in favor of the `thinking` option. The `Query` object returned by `query()` has five configuration methods:

```typescript
setPermissionMode(mode: PermissionMode): Promise<void>;
setModel(model?: string): Promise<void>;
setMaxThinkingTokens(maxThinkingTokens: number | null): Promise<void>;
updateSettings(
  source: 'localSettings' | 'userSettings',
  settings: Record<string, unknown>,
): Promise<void>;
```

The fifth is `applyFlagSettings(settings)`, which merges settings into the session's flag settings layer at runtime. `setPermissionMode()`, `setModel()` and `applyFlagSettings()` are only available in streaming input mode. A session in `auto` mode changes to `default` mode if `setModel()` picks a model that doesn't support auto mode. `updateSettings()` writes one allowlisted key to the project's local settings file or your user settings file so that it persists for later sessions, and it requires TypeScript SDK v0.3.257 or later.